**The Apple Foundation Models package and the OpenAI SDK layer**

Apple Foundation Models is the name of a Swift package that makes Claude available as a language model within Apple's Foundation Models framework. OpenAI SDK compatibility is a layer through which code written with the OpenAI SDK can call the Claude API. That layer has a stated purpose, which is testing and comparing models. Both are Claude Messages API features.